**Q: Could someone show a complete MCP tool in Python that returns a document's text given its ID? I'd like it to handle bad IDs too.**

Here is one for version 1 of the MCP Python SDK, with the documents kept in a dictionary called `docs`:

```python
from mcp.server.fastmcp import FastMCP
from pydantic import Field

mcp = FastMCP("DocumentMCP", log_level="ERROR")

docs = {
    "report.pdf": "The report details the state of a 20m condenser tower.",
}

@mcp.tool(
    name="read_doc_contents",
    description="Read the contents of a document and return it as a string."
)
def read_document(
    doc_id: str = Field(description="Id of the document to read")
):
    if doc_id not in docs:
        raise ValueError(f"Doc with id {doc_id} not found")

    return docs[doc_id]
```

An unknown ID raises a `ValueError` that names the missing document, and a known ID returns `docs[doc_id]`. Install `"mcp[cli]<2"` to run it, because version 2 renamed `FastMCP` to `MCPServer` and the import fails there.